A Claude Desktop SSH remote session that shows `Managed settings on <host> block desktop skills and plugins.` has loaded none of the device's plugins. Users on a version earlier than Claude Desktop 19.9903.0 see text that begins `Desktop skills and plugins are off in this session.` The hooks configured on the host itself are not affected and continue to run. This behavior comes from the `disableSideloadFlags` key, set to `true` in the host's Claude Code managed settings.